**`references/`, `assets/`, and `scripts/` in a plugin skill**

These three folders hold a Claude plugin skill's supporting files, meaning material too detailed for the skill's main `SKILL.md` file. `references/` is for documentation that Claude reads when needed, `assets/` is for templates, images, and data files, and `scripts/` is for code. They live inside the skill's folder. Each supporting file should be mentioned in `SKILL.md` so Claude knows when to load it, with a line such as:

```markdown
Pick the category from `references/categories.md`
```